Kenji does his data-pipeline work on a remote server and often picks up earlier conversations there. When he packages his Claude data for a new laptop, the closing screen lists several of those sessions as left behind.

These are Code sessions resumed from an SSH host: each one continues a conversation that he selected with `/resume`. An export from Claude Desktop on third-party (3P) doesn't move them, and it names them on its last screen. Their conversations are saved on the SSH host, so Kenji continues one from the new laptop by resuming the session that is saved on the host.

He should also expect his other Code sessions on an SSH host to stay behind, since an export doesn't move those either.